Skill deletion in the Claude Skills API follows opposite rules depending on the `skills-2025-10-02` beta header. Without it, deleting an Agent Skill deletes every version too, and deleting a Skill's only version returns a 400 error; upload a replacement version first, or delete the Skill. With the header, deleting a Skill returns a 400 error as long as any version exists, and deleting the only version is allowed, which leaves a Skill with no versions.